A Bundle, as the Anthropic Terraform provider's documentation for `anthropic_beta_claude_tag_bundle` defines it, is "a named set of access that Claude can use in a Slack channel or a Slack workspace." Five kinds of access make up that set: connectors, Plugins, repositories, credentials, and domains. The `anthropic_beta_claude_tag_bundle` data source, part of the public beta provider `anthropics/anthropic`, reads one such Bundle.